`server.config` is where a Kubernetes deployment of self-hosted Claude Managed Agents changes its authorizer version for 0.20.0. If your own authorization service controls access in place of the built-in roles, replace `auth.server/authorizer@v1` with `auth.server/authorizer@v2`. Make this edit in the new release's settings and not in the running release's, because the old release accepts only `@v1`. Skipping the edit has a cost too: release 0.20.0 doesn't start with `@v1`.